**Q: I subscribed to Claude Max two days ago and can't claim the included API credits. My friend on Pro can't either. What are the rules?**

You're too early, and your friend is on a plan that doesn't qualify. A new subscriber has to spend 7 days on an eligible plan before claiming the monthly Claude API credits, so you can try again once that week has passed.

The eligible plans are Max, Ultra, and Team, and the plan has to be active and in good standing. Three plans don't include these credits at all: Free, Pro, and Enterprise. Waiting won't help your friend while they remain on Pro.